**Can we opt out of Access Transparency in a workspace that uses Enterprise Frontier Safeguards? And is it now running everywhere in our org?**

No on both counts. Access Transparency, the feature that records each time someone at Anthropic views your data, comes on by itself under Enterprise Frontier Safeguards (EFS) or Enterprise Data Controls (in beta on Claude Platform), and you have no way to switch it off.

That automatic activation happens workspace by workspace. If you enabled EFS in a single workspace, that one gets `anthropic_access` events in the Compliance API Activity Feed, and the rest get no records. The exception is an organization that has Access Transparency on for the entire organization, in which case the other workspaces get records too.